No partial credential is left in a Claude Tag Bundle after a refused attempt to add one. A single refused field, whether `display_name`, `allowed_hosts`, `path_prefixes` or `auth`, means that none of the request is saved. This is how the add request, `POST /credentials`, behaves in the beta Claude Tag API for Claude Enterprise organizations.